**Missing to-do list and auto mode after moving to Sonnet 5.6 on AWS**

Two side effects came with Sonnet 5.6 in Claude Code 2.1.354 (December 21, 2026). The release pointed `sonnet` and `opusplan` at Sonnet 5.6, replacing 4.5 in most Amazon Bedrock regions and 4.6 on Claude Platform on AWS. That move turns the to-do list off; keeping the list requires `CLAUDE_CODE_ENABLE_TODO_TOOLS=1`. On Amazon Bedrock, terminal and VS Code sessions that were moved to Sonnet 5.6 and had no mode set began starting in auto mode. Preventing that means setting `disableAutoMode` to `"disable"`.